Anyone looking to reach Filevine's legal AI assistant from Claude can find it in the Claude marketplace. The assistant is called LOIS, and its connector appears at claude.com/marketplace/plugins/lois, on a page that carries an "Add to Claude" link. Using the connector requires a Filevine account with the LOIS product.